The science reference of Anthropic's `k12-lesson-plan-creation` skill lists quantitative reasoning among its non-negotiables for grades 6–8, stating that it "is not optional." The rule carries a condition: if the data is quantitative, students must use numbers, and not just qualitative descriptions, in their claims and in their CERs, which are written Claim-Evidence-Reasoning responses.